**What a project tags update request changes**

A project tags update request in the beta Claude Enterprise Admin API (`client.beta.organization.apps.projects.tags.update` in the Python SDK) touches only the tags that it names. A claude.ai project tagged with both `cost_code` and `team` keeps its `team` value when the request sends `tags={"cost_code": "CC-4410"}`. The request is also all-or-nothing: if the API refuses any one of the tags, nothing on the project changes.